**Design note: operations and cost reporting for a service on Claude in Microsoft Foundry**

*Scope.* This note covers logging, rate limit visibility and cost reporting for an internal service that calls Claude through Microsoft Foundry.

*Logging window.* We will log activity on a rolling basis and keep no less than 30 days. That matches Anthropic's recommendation of at least a 30-day rolling window, whose purpose is to understand usage patterns and investigate potential issues.

*Where logging is configured.* Azure's logging services are set up inside our own Azure subscription. Turning them on does not give Microsoft or Anthropic access to our content beyond what billing and service operation require.

*Rate limit visibility.* Our dashboard cannot be fed from Anthropic's standard rate limit response headers, because Foundry does not send them. The missing set is the `-limit`, `-remaining` and `-reset` variants of three header families: `anthropic-ratelimit-tokens`, `anthropic-ratelimit-input-tokens` and `anthropic-ratelimit-output-tokens`. A value such as `anthropic-ratelimit-output-tokens-reset` will therefore never arrive. We will manage rate limiting with Azure's monitoring tools.

*Cost reporting.* Claude usage on Foundry is charged through the Azure Marketplace in Claude Consumption Units (CCUs). Metering is hourly, and the invoice comes monthly in arrears on our Azure bill, so finance should expect the charge after the usage period.

*Rejected idea.* One proposal was a "credits remaining" alert. We dropped it because CCUs are not prepaid credits. No CCU balance exists to run down, and there is no CCU commitment to measure progress against.